An upgrade wipes the install path of Anthropic's healthcare plugin, since that path is a versioned cache, so the fraud-detection skill's reference guide says never to write there. Data goes to a separate location instead, filled at runtime and kept out of commits to anthropics/healthcare. A quarter's reference database of roughly 37M rows and 2GB lands at `data-cache/reference/<quarter>/reference.duckdb`, together with `policy/*.txt`, and following `LOAD-CLAIMS.md` produces `data-cache/corpus.duckdb`. All of these sit under `~/.claude/data/healthcare/fraud-detection/`, whose parent can be changed with `$CLAUDE_HEALTHCARE_DATA`.